A new version of a Terraform-managed Claude skill holds only the files that the configuration declares, so anything left undeclared is missing from that version. The declared files share a single top-level directory whose root contains `SKILL.md`, as `sql-style/SKILL.md` and `sql-style/conventions.md` do. In the Anthropic Terraform provider, each one is listed on the `anthropic_skill` resource through the Block Set named `file`.